**Delivering One Embedded Zoom Meeting Feature on Several Native Platforms**

The partner-built Zoom plugin for Claude, published in the GitHub repository anthropics/knowledge-work-plugins, helps developers plan, build and debug Zoom integrations. Among its general use cases is one titled "Native Meeting SDK Multi-Platform Delivery." It describes a flow for teams that need the same embedded meeting product capability on more than one native stack. The stacks it names are Android, iOS, macOS and Unreal, and its stated aim is to keep behavior and auth patterns consistent across them.

Three situations call for this flow. The first is shipping a shared meeting feature set across multiple native clients. The second is needing consistent auth/signature and role policy on every platform. The third is needing version-drift guardrails and staged rollout checks for each platform.

The plugin is organized into skills, and a use case lists the ones it draws on as an ordered "skill chain." This use case has six links. It opens with the root skill, meeting-sdk, then moves through the four platform skills in the order meeting-sdk/android, meeting-sdk/ios, meeting-sdk/macos and meeting-sdk/unreal. The oauth skill comes last.

The typical flow begins on the server. Before any platform work is validated, the team standardizes server-side signing and role policy once, so that a single policy serves all of the platforms. This opening step corresponds to the second of the three situations, the need for consistent auth/signature and role policy.